**What are the exact clicks to block a connector's in-conversation app for a whole Claude organization?**

You need to be an Owner on a Team or Enterprise plan. After noting the tool names under **Interactive tools** in your own connectors list (https://claude.ai/customize/connectors/yours), do this:

1. Go to **Organization settings > Connectors** at https://claude.ai/admin-settings/connectors and select the connector.
2. Find **Tool permission restrictions** or **Tool permissions**. If the page has tabs, check under **Tools** or **Configuration**. If no tools appear, connect the connector with your own account first.
3. Select **Blocked** for each interactive tool.

Everyone in the organization who uses the connector is then restricted, and individual users can't override the block.